**Q: I want Claude to turn my class notes into a deck using the claude-for-legal law-student plugin. What do I need to hand it, and where do the cards end up?**

Use the `--generate` mode of `/law-student:flashcards`. It takes a subject, which is a class name or topic, and material to build from. That material can be an outline path, your notes, or the existing outline recorded in the plugin's `CLAUDE.md` file at `~/.claude/plugins/config/claude-for-legal/law-student/CLAUDE.md`. You may also set a card count target. If you leave it out, the default is 10-20 cards per session.

The finished cards are written to a markdown file under the subject's folder:

```
~/.claude/plugins/config/claude-for-legal/law-student/flashcards/[subject]/cards.md
```